# How to raise effort on a Claude Haiku 5.5 job that runs without thinking

Suppose a classification job on the Claude API turns thinking off for Claude Haiku 5.5 and you want more effort on it. Effort is the level set in `output_config.effort`. The request currently holds these fields:

```json
{
  "model": "claude-haiku-5-5",
  "thinking": {"type": "disabled"},
  "output_config": {"effort": "low"}
}
```

**1. Pick the target level.** Up to `high`, change only the effort value. Thinking can remain off.

**2. Recognize the ceiling.** Setting `xhigh` or `max` next to `"disabled"` returns a 400 `invalid_request_error`:

```text
output_config.effort '{level}' is not supported when thinking is disabled on this model. Use effort 'high' or below, or enable thinking.
```

Here `{level}` is the level you sent. Claude Opus 5 has the same limit, and so does Claude Sonnet 5.5, which turns thinking off with `"between_tools"`.

**3. Go above `high` with adaptive thinking.** On these three models, `xhigh` and `max` require it. Delete the `thinking` field, or write it as `{"type": "adaptive"}`:

```json
{
  "model": "claude-haiku-5-5",
  "thinking": {"type": "adaptive"},
  "output_config": {"effort": "max"}
}
```

**4. Check for effort changes inside conversations.** A per-message effort change sets a level partway through a conversation. If one sets another level while thinking is off, the API can answer with a 400 `invalid_request_error` stating that effort cannot change when thinking is disabled on this model. When that error appears, remove the per-message change or move the request to adaptive thinking.